The Entity Use clause of the Official MCP Registry Terms of Service applies when someone accesses or uses the Registry on behalf of an entity. That person represents and warrants that they have authority to bind the entity to the terms. Accepting the terms is then done on the entity's behalf, and every reference to "you" in them means the entity. The Registry, now in preview, is the centralized repository of community-developed Model Context Protocol (MCP) servers at https://registry.modelcontextprotocol.io/.